Keeping session code away from the full set of stored files shapes how a Docker Compose operator connects self-hosted Claude Managed Agents to a bucket. Say the host already has a cloud role, and granting it access to the bucket looks like the shortest path. Code in a session could take that role and get to all the files. The correct setup for the preview Files API gives the bucket its own credential and passes it to the server.